# Troubleshooting: a tenant administrator can't be removed in Claude for Government

**Symptom:** On the Admins page of the Claude for Government tenant admin portal, you cannot take a name off the tenant administrator list, which is the list of people with tenant-level administrative access.

**Cause 1: The name is yours.** Self-removal is not allowed. Ask a different tenant administrator to remove your access.

**Cause 2: The person is the last remaining tenant administrator.** The final name on the list cannot be removed. This safeguard keeps the tenant from ending up with no administrative access at all.

**Cause 3: The person is the last administrator at a verified domain.** This rule applies once single sign-on is connected. From then on, the last tenant administrator whose address is at a verified domain stays on the list, even when administrators with other addresses remain.

**Fix for causes 2 and 3:** Add another administrator first, and for cause 3 choose someone whose address is at a verified domain. Type a name or email address under **Add admin**, pick the person from the results, click **Grant admin** and confirm. Anyone in the tenant with an active account turns up in this search regardless of role. If you are the sole administrator and want to step down, add your successor this way and have them remove you.

**Related problem: nobody on the list can sign in.** When the only tenant administrator has left the agency or lost access to their account, contact Anthropic to have a new tenant administrator appointed.